To know which dynamic workflow runs are still open in a Claude Managed Agents session (beta), record run IDs in a set as events stream in. An ID enters when its run is created and leaves when the run's status is ended. An error report is no reason to drop it: `workflow_run.error` leaves the run open. The TypeScript version reads `event.workflow_run_id` in two cases of a `switch (event.type)`, with `const openRuns = new Set<string>()` declared earlier.

```typescript
case "workflow_run.created":
  openRuns.add(event.workflow_run_id);
  break;
case "workflow_run.status_ended":
  openRuns.delete(event.workflow_run_id);
  break;
```